A saved portfolio is a permanent write to the advisor's library, since no tool in the plugin can delete one. The save therefore waits for agreement, requested in a line brief enough to answer at a glance and ending "OK to save it, or should I leave the analytics out?" That request also covers what would be saved, where, under which name, why, and that it can't be deleted. Merely saying a save is coming is not a request. The requirement is part of the portfolio-rebalance-review skill in Anthropic's Claude for Financial Advisors plugin.